According to the `/oss-review` skill in the ip-legal plugin of Anthropic's claude-for-legal repository, GPL-2.0-only combined with Apache-2.0 is historically a known license incompatibility. The skill also tells Claude to check combinations of MPL, EPL and GPL carefully. Incompatible combinations are one of the failure modes the skill calls out in the top-of-memo flags of its open source review memo.